# Session resources in Claude Managed Agents on Amazon Bedrock

A Claude Managed Agents session on Amazon Bedrock runs its built-in tools in a sandbox, which the request names by ARN in `environment_id`. The beta Create Session request, `POST /anthropic/v1/sessions`, describes what that sandbox works with through the optional `resources` array. Four entry types exist: `memory_store` attaches a memory store, `s3_mount` mounts an S3 folder, `s3_object` copies in one S3 file, and `sandbox_path` points at a folder or file the sandbox already holds. One session can list up to 8 `memory_store` entries and up to 20 entries of the other three types combined. Sending null for `resources` is the same as leaving it out.

The two S3 types differ in timing. A mounted folder is mounted again every time the sandbox starts. An object is copied at the first start, and a later start copies it again only when the earlier copy is gone. An agent that edits such a copy should save the result in an `s3_mount` folder mounted `read_write` if the change must be kept.

Both S3 types have prerequisites. S3 folders and files must be turned on for the account; if they are not, the request fails with a 400 error, and your AWS contact is the person to ask. The agent needs the `read` tool enabled. The `environment_id` must name an AgentCore Runtime on platform version V2, or an endpoint of one, whose image supports S3 folders and files. A mismatch there produces either a 400 error at creation or a failure at every sandbox start, `s3_mount_error` for folders and `s3_copy_error` for objects.

Labels for the session itself belong in a separate optional parameter, `metadata`. It holds arbitrary string pairs: no more than 16, with keys of up to 64 characters and values of up to 512.